**What if the backup model doesn't support my effort or thinking setting?**

*My requests set an effort level and sometimes fast mode. If the Claude API hands a refused request to a different model that lacks those, do I get an error I can catch?*

No error is raised. In server-side fallback, the beta Messages API feature that reruns a refused request on another model, a fallback model missing your effort level, your thinking type, or fast mode applies its own default for that setting and carries on. The answer may therefore have been produced under different settings than you requested, with no failure to alert you.

You can tell when this might apply by checking the response: its `model` field names the model that answered, and a `fallback_message` entry in `usage.iterations` shows a fallback model ran.